# Requesting per-project chat activity from a shell

To pull chat project activity for a Claude Enterprise organization from the command line, put an API key with the `read:analytics` scope in `ANTHROPIC_API_KEY` and run this one-line command:

```bash
curl https://api.anthropic.com/v1/organizations/analytics/apps/chat/projects -H 'anthropic-version: 2026-10-21' -H "Authorization: Bearer $ANTHROPIC_API_KEY"
```

The command sends a version header and an authorization header and adds nothing to the query string. It is the minimal form of a request to Get Chat Project Usage, the Claude API endpoint that lists activity metrics project by project.